The Python environment inside the Claude API's code execution tool processes various file types that were uploaded through the Files API. These include CSV, Excel workbooks (.xlsx and .xls), JSON and XML. Images in JPEG, PNG, GIF and WebP format are covered too, along with text files such as .txt, .md, .py and others. An uploaded file is referenced in the user message with a `container_upload` content block.